`agent.tool_use`, `agent.mcp_tool_use` and `agent.custom_tool_use` are the events that can justify a `requires_action` idle in a self-hosted Claude Managed Agents session. The first two count as pending when they were evaluated as `ask` (`evaluated_permission === 'ask'`). An `agent.custom_tool_use` still to be answered counts as well. If `session.status_idle` reports `requires_action` and none of these is outstanding, the worker failed its claimed work item, and the client should surface the failure instead of running `continue` forever.